**Q: I thought the Vertex AI course on Claude Academy only had one test at the very end. Is that right, and how long does it take?**

There is more testing than that. "Claude with Google Cloud's Vertex AI" on Claude Academy has 9 quizzes in total. Each of the eight topic modules closes with its own quiz, from the quiz on accessing Claude with the API through to the quiz on agents and workflows. The ninth is the final assessment quiz, labelled Quiz 9 of 9, and it is listed at 20 minutes. It comes directly after the quiz on agents and workflows, and the next item after the final assessment quiz is the completion badge.